Throwing from a tool doesn't send a stack trace to Claude. When an agent uses the tool runner, the beta SDK helper that calls your tools automatically, the runner intercepts the thrown exception. Claude then receives the exception's message alone, or its type and message if the SDK is Python. Handing the error to Claude is the default behavior, and it gives Claude the chance to respond to the failure. The tool result that carries it is flagged `is_error: true`.